The Model Context Protocol (MCP) deprecated registry, `deprecated.mdx`, changes at two moments under SEP-2596 (created 2026-04-17, Final). A deprecation adds a row for the feature. A removal does not delete that row; it moves it to a Removed section on the same page and attaches a link to the changelog entry for the removal. Because removed features stay listed in this way, the page works as the historical record as well as the list of features that are currently Deprecated.